**NextGen, Traditional UBE and State-Specific Exams Compared**

The `bar-prep-questions` skill in the law-student plugin of Anthropic's claude-for-legal repository describes the bar exam as being in transition. By its account, as of the July 2026 administration the NextGen Bar Exam had launched in some jurisdictions while others continued to give the traditional Uniform Bar Exam (UBE). It sorts exams into three groups.

| Format | How the skill describes it | NCBE page for subjects |
|---|---|---|
| NextGen Bar Exam | Developed by the NCBE; launched July 2026 in some jurisdictions | https://www.ncbex.org/exams/nextgen |
| Traditional UBE | Made up of the MBE, MEE and MPT | https://www.ncbex.org/exams/mbe and https://www.ncbex.org/exams/mee |
| State-specific exams | A separate category, including California, Louisiana and Puerto Rico | None named |

Which format a jurisdiction uses, including whether a state has moved to NextGen, is listed at https://www.ncbex.org/ under "Exams", in the jurisdiction information. The skill treats the NCBE as the authoritative source.

Subject scope differs materially between the first two formats. According to the skill, subjects that NextGen no longer tests independently include Trusts & Estates, Family Law, Conflict of Laws and Secured Transactions. Some concepts from them may still surface inside integrated "foundational concepts and skills" questions, but they are not standalone subjects in the way they were on the MEE.

Because of that difference, the skill calls checking the exam format and subject list against the NCBE's current outline "the single most important thing you can get right". Studying the wrong list is the one mistake it says it cannot undo. Where a prep course and the NCBE outline disagree, its advice is to follow the NCBE outline and tell the prep course.